Before building any automation, Owen, a consultancy's systems administrator, wants to push one packaged plugin to his organization from a terminal and see what happens.

Create Plugin, in the Plugins API, does this with a single cURL call. It accepts an Admin API key with the `write:plugins` scope:

```bash
curl https://api.anthropic.com/v1/organizations/plugins \
    -H 'Content-Type: multipart/form-data' \
    -H 'anthropic-version: 2026-10-21' \
    -H "Authorization: Bearer $ANTHROPIC_API_KEY" \
    -F 'files[]=@/path/to/file'
```

The file can be one `.zip` or `.plugin` archive holding all the version's files, which must include the manifest `.claude-plugin/plugin.json`. The form part has to be named `files[]`, since a part named plain `files` is not read. The header `anthropic-beta: ce-plugins-2026-09-01` is accepted but not required, and a request without it must send `anthropic-version`.

Owen's organization must be on Claude Enterprise. Claude Platform (Claude Console) organizations and organizations with HIPAA readiness enabled cannot use the Plugins API.